# Frequently asked questions before adopting Claude Managed Agents cloud environments

Claude Managed Agents runs an agent inside a sandbox, and an environment is the saved configuration for that sandbox. With a `type: cloud` environment, every session receives a fresh, isolated Linux container. The answers below cover access and status.

**Is the Claude API the only way in?**
No. Cloud sandboxes can also be used through Claude Platform on AWS and through Claude Models on Google Cloud (Anthropic managed). Access through either of those is in beta, as it is on the Claude API.

**Can a particular model take the feature out of beta?**
It cannot. The beta status belongs to cloud sandboxes on every model, so an agent on `claude-opus-5-5` and an agent on `claude-haiku-4-5-20251001` both use a beta feature.

**How many beta headers does a request need?**
One is listed as required for cloud environments: `managed-agents-2026-04-01`. Requests that use cloud sandboxes have to carry it.

**Each session has an isolated container. Does that amount to zero data retention?**
Isolation and retention are separate matters. Isolation means that sessions do not share filesystem state. Zero data retention (ZDR) is a data-handling program, and cloud sandboxes are not eligible for it. The single exception applies to self-hosted Managed Agents under Legacy ZDR, where self-hosted means that the sandboxes run on the developer's own infrastructure. A `type: cloud` environment falls outside that exception, so a workload that requires ZDR cannot obtain it there.

**Do many sessions need many environments?**
One environment is enough. It is created once, and its ID is passed each time a session starts.